A member's own email or calendar, linked through their personal claude.ai connectors, becomes usable by Claude in a one-to-one Slack direct message if that member has connected a Claude account. In that conversation, Claude Tag (the Claude app for Slack) runs on the member's own account, giving it a path to outside tools apart from the connectors admins set up. Healthcare organizations that keep protected health information away from Claude close this direct-message path by leaving the **Allow direct messages** toggle turned off.